A release engineer is reading Claude Code's debug log, produced with `claude --debug-file <path>`, to learn why a packaging script left no output. He searched for the word `finished` and found nothing for that script or for his end-of-session cleanup.

Both scripts are command hooks, and the `Hooks:` lines that Claude Code v2.1.296 or later writes for them don't always read `finished with status`. A run can also end in these ways:

* `timed out after <N>ms`
* `cancelled`
* `moved to the background`
* `failed to start`

Searching for `Hooks:` and the script's name, which appears in brackets, shows which ending applied to the packaging script.

The cleanup is a different case. On some events, such as `Notification`, `SessionEnd`, and `PreCompact`, a command hook leaves a `completed with status` line without a duration, so he should search for that phrase.